**The speakerphone example from Anthropic's science team**

"From a short prompt to a working speakerphone" is a reading in AI Fluency for Scientists (beta) on Claude Academy. Anthropic's science team reported that earlier Claude models could not reliably lay out a circuit board. Given a short prompt for a speakerphone, a newer model drew the circuit, laid out the board, designed the case and wrote the firmware, working in a circuit board company's design software. Engineers built the prototype, and it worked with no fixes to the circuit. The prototype was not validated or certified. Anthropic has a commercial relationship with the company.